`approved_call_count` is a required number on the Claude Compliance API activity `claude_artifact_connector_share_created`, which is recorded when a member turns on Live sharing for a connector (MCP server) on an artifact. It gives the number of distinct connector calls the member approved in that share. The calls themselves are not part of the record. Next to it, `claude_artifact_id` holds the tagged ID of the artifact and `mcp_server_id` holds the tagged ID of the shared connector.